"Is it done yet?" keeps appearing in the chat channel of a team that sells a Claude-based warehouse inventory assistant. They created a staff organization this morning, were told that their retention arrangement would carry over, and nobody knows how to confirm it.

The Claude Console shows the answer. Their new internal organization was made for Enterprise Frontier Safeguards (EFS), a Claude Platform beta, and is awaiting a copy of Legacy zero data retention (Legacy ZDR). An admin switches to the internal organization and reloads its Data retention page at https://platform.claude.com/data-controls/retention. The value to read is under **Policy for new workspaces**. It shows **Anthropic managed** beforehand, and **Legacy ZDR** replaces it once the copy is on.

Requests sent earlier than that are retained. If Legacy ZDR doesn't turn on, the team asks its Anthropic account team.